The Nimble connector for Claude provides 18 tools, according to its Claude marketplace listing. Among them are `nimble_search`, `nimble_extract`, `nimble_extract_async`, `nimble_map` and `nimble_task_results`. The other 13 are four crawl tools and nine agent tools. Nimble offers real-time web search and extraction for AI agents, and every tool name starts with the prefix `nimble_`.